# Design note: keep Claude Code cloud session work on a pushed branch

**Decision.** In Claude Code cloud sessions that can push to a repository, the team asks Claude to commit and push as work progresses, and keeps the repository on github.com with the Claude GitHub App installed.

**Reason 1: the VM is not permanent.** In an Anthropic-hosted environment, staying busy does not preserve a session's VM. It is reclaimed no later than 30 days after creation. Unpushed commits and file edits are among the things that a replacement VM does not restore, so pushing regularly is how work is kept.

**Reason 2: some problems are solved by changing sessions.** After you connect your computer to a cloud session, it can show `Sign in again to load this session`, and turning **Require trusted devices** off does not rule that out. The way to stop the prompts is to sign in, have Claude commit and push (where the session is able to), and begin a new cloud session from that branch with no computer connected.

**Reason 3: archived sessions take no new messages.** Sending to one with `claude --cloud <session-id>` returns `cloud session <id> is archived and cannot accept new messages`. The remedy is a new session.

**Reason 4: `/big-bets` can be blocked from uploading.** The `/big-bets` command has Claude find and rank high-value jobs in a cloud session and requires access to auto mode. While the organization's **Allow self-hosted environments** setting is on, a run that must upload the repository halts with `Your organization doesn’t allow this upload`. A repository pushed to github.com with the Claude GitHub App installed avoids that upload.